Local sessions, the Claude Compliance API's term for sessions that run on users' machines, never go through a provisioning (`pending`) state. As a result, the 404 `Local session not found.` has no transient form and does not signal a session that is about to start. Remote sessions, which run in the cloud, behave differently: a `pending` one returns `Remote session not found.` from its messages endpoint until it starts.